**New to prompt caching here. On Claude Fable 5.2, what do I pay to put content in the cache, and what do I pay to reuse it?**

Prompt caching has separate prices for a cache write (storing prompt tokens) and a cache read (reusing stored tokens). On Claude Fable 5.2, per million tokens (MTok), they are:

| Operation | Price |
| :---- | :---- |
| 5-minute cache write | $10 / MTok |
| 1-hour cache write | $16 / MTok |
| Cache read | $0.20 / MTok |

Compare these with the model's base input price of $8 / MTok. Either kind of write costs more than ordinary input, and the 1-hour write is double the base rate. A read costs only 2.5% of it. That percentage isn't universal, because cache read pricing differs from one Claude model to another.